Taped to a wiki page at a language-tutoring startup is a hand-kept table: one row per Claude model, with columns for "still around until" and "works where." The engineer who built it left months ago, and nobody trusts the dates anymore. The app grades essays by calling Claude through Claude Models on Google Cloud (Google managed), the offering that Google operates as part of Google Cloud's Agent Platform.

The team can retire the table and link to Google Cloud's page titled "Anthropic Claude models on Agent Platform":

https://docs.cloud.google.com/gemini-enterprise-agent-platform/models/partner-models/claude

That page answers both columns. It shows which Claude models each region offers, and it gives their retirement dates. Before planning next term's grading pipeline, the developer opens it, finds the model the app calls, notes when that model retires, and confirms that the region the app uses offers it.